**Authenticating background updates of a private HTTPS marketplace**

For Claude Code to refresh a private plugin marketplace over HTTPS in the background, something on the user's machine must hand git a saved credential silently. Background auto-update, the unattended refresh after a session starts, has no way to ask the user for one. A git credential helper fills this role, provided that it already stores a credential for the marketplace's host. Helpers that behave this way include `git-credential-store`, the macOS Keychain helper and Git Credential Manager.